Claude Science, the agentic research app from Anthropic, is built first for computational and dry-lab biologists. Its starter catalog skews to biology. The core of the product is not limited to that field, however: Anthropic states that it extends to chemistry, neuroscience and ML (machine learning) research.